Claude, used in the Claude.ai app, can take a single piece of content, such as a blog post, whitepaper or presentation, and rework it into several formats for different platforms and audiences. The work is divided: the person brings the core ideas and strategic thinking, and Claude adjusts format and tone for each channel. A social post gets the tone that suits social media, an email subject line gets brevity, and podcast material gets a conversational style. Across all versions, the core message and brand voice stay consistent.